**Change review: "Disable the Compliance API on the parent organization during the reorg"**

*Request.* An administrator of a Claude Enterprise tenant proposes switching off the Claude Compliance API on the parent organization for two weeks. The parent is the organization that centralizes identity, SSO, and SCIM for the linked organizations beneath it. The request claims the change is fully reversible and applies to every organization in the tenant.

*Reviewer comments.*

1. **The mechanism is right.** No separate shutdown procedure exists. The **Compliance API** toggle that enabled the feature during setup is also the control that disables it.

2. **"Fully reversible" is wrong.** The toggle can be flipped back, but activity and transcripts missed during those two weeks are gone for good. Please rewrite this line so that approvers see the permanent loss.

3. **Spell out the Activity Feed impact.** The Activity Feed is the record of activity events across the organization. Events logged before the switch stay in place and are not deleted. New activity goes unrecorded for the whole window, and re-enabling restarts recording only from that moment.

4. **Add local sessions.** As a Claude Enterprise organization, we also stop capturing local session transcript content. Capture picks up when the API is on again, with no backfill of the two weeks.

5. **"Every organization" is wrong.** One of our linked Claude Console organizations has Enterprise Frontier Safeguards. Disabling the API on the parent leaves it running for that organization. Only a limited set of endpoints, including `GET /v1/compliance/activities`, will work there, and only with a credential restricted to that organization. Activities that belong to the parent, such as member sign-ins and group changes, won't be recorded.

*Decision.* Returned for revision of items 2 through 5.